A file-not-found error on a workload's first Claude API request, when Workload Identity Federation (WIF) is in use, indicates that the identity token's path does not exist. The timing follows from how the Anthropic SDK works: it waits until exchange time to open the JWT file. Verify the mount of the projected-token volume, then compare the token's real location with the path set in `ANTHROPIC_IDENTITY_TOKEN_FILE`.